After two slow weeks, a dog-grooming business owner named Victor is convinced his ads have broken and is ready to shut them off tonight.

The ad-manager skill in Anthropic's Small Business plugin cautions Claude against reading two weeks as a trend. Small accounts swing hard from week to week, it says. The skill claims that half of all "the ads stopped working" panics are normal variance, the ordinary ups and downs in results, and that reacting to them destroys the ad platform's learning and makes results worse.

Its good example, with sample figures, looks at a week where cost per lead hit USD 89 against a USD 54 average, notes that this was 6 leads in a rainy week and inside the account's normal swing, and recommends doing nothing yet. Action comes only if the cost stays above USD 70 for three straight weeks.